Lokalise, the localization platform that uses Claude in its AI translation engine, did not always serve the range of customers it has now. It began by serving developers and product managers. From there it evolved to support enterprises in three sectors, namely technology, financial services and healthcare, along with startups that are entering new markets, according to the Lokalise case study on claude.com.